The official MCP Registry is a metadata catalog for Model Context Protocol (MCP) servers. It is not a package registry. Hosting server code or binaries is out of its scope, and so are distributing them and executing them. What the registry provides is information about publicly available MCP servers rather than the servers' code itself.